`product` identifies which Claude product produced the activity in a row of the beta Get Skill Usage endpoint for Claude Enterprise organizations. It is present only when the request grouped by `product`:

```
GET /v1/organizations/analytics/skills?group_by[]=product
```

The value is one of the canonical Cost & Usage product names: `chat`, `claude_code`, `cowork`, `office_agent`, or `chat_cowork_unified` (Chat and Cowork unified). For an `office_agent` row, the breakdown by surface is found in that row's `office_metrics`.